**Q: In `claude mcp list`, one server says "Pending approval" and another says "Disabled for this project". What's the difference?**

Both are Claude Code statuses for Model Context Protocol (MCP) servers, and they have separate causes and fixes.

``⏸ Pending approval (run `claude` here and approve when asked)`` marks a project-scoped server, the kind shared with everyone who clones the project, that you haven't approved yet. Start `claude` in that directory and approve it when prompted.

`⊘ Disabled for this project (re-enable via /mcp)` marks a server that's turned off for this project because it appears in the project's `disabledMcpServers` list. To turn it back on, use the `/mcp` command inside a `claude` session.